**A progress update's neighbors in the response**

A progress update (Claude API beta, on supported models such as Claude Opus 5.6) is Claude's note introducing a tool call. It is a standalone `thinking` block with its own signature. Any reasoning block precedes it, and the `tool_use` or `server_tool_use` block it introduces follows immediately.

```json
[
  { "type": "thinking", "thinking": "", "signature": "EqMBCkYICxIM..." },
  { "type": "thinking", "thinking": "Tokens in auth.py last an hour. Checking whether session.py refreshes them.", "signature": "Es8CCkYICxIM..." },
  { "type": "tool_use", "id": "toolu_01A09q90qw90lq917835lq9", "name": "read_file", "input": { "path": "session.py" } }
]
```